# Choosing OIDC or a PAT for MCP Registry publishing in GitHub Actions

A GitHub Actions job has to log in to the MCP Registry with the `mcp-publisher` command-line tool before it can publish a Model Context Protocol (MCP) server. Two of the login methods are OIDC (OpenID Connect) and a PAT (personal access token). They differ in command, permissions and secret handling.

| | OIDC | PAT |
|---|---|---|
| Status | Recommended | Alternative |
| Login command | `./mcp-publisher login github-oidc` | `./mcp-publisher login github --token ${{ secrets.MCP_GITHUB_TOKEN }}` |
| Job permissions | `id-token: write` and `contents: read` | `contents: read` only |
| Secret in the login command | None | `MCP_GITHUB_TOKEN` |

**Start with OIDC.** It is the recommended method, and its extra requirement is the `id-token: write` permission on the job.

**If you use a PAT, protect the token.** Do not store `MCP_GITHUB_TOKEN` as a plain repository secret. Put it in a protected GitHub Environment, restrict that environment to your default branch / release tags, and name it on the job:

```yaml
jobs:
  publish:
    runs-on: ubuntu-latest
    environment: mcp-registry-publish
    permissions:
      contents: read
```

Whichever login you pick, the final step is identical: once authenticated, the workflow runs `./mcp-publisher publish` to send the server to the registry.

Neither choice changes the registry's status. The MCP Registry is currently in preview, which means breaking changes or data resets may occur before general availability. Problems go to the GitHub tracker at https://github.com/modelcontextprotocol/registry/issues.